**Q: I keep all my work spending in Expensify. Is there any way to get Claude to look at that data directly, or do I have to bring it over myself?**

There is a direct route. The Claude marketplace has an Expensify listing, and what it offers is the Expensify MCP server, a connector that links Claude directly to your Expensify account. The listing sums up its purpose in one line: "Search and analyze your Expensify data". The listing page has an "Add to Claude" link. After the server is connected to your account, you ask your questions about Expensify data from within Claude itself.